**Vault (Claude Managed Agents)**

A vault is the store for secrets in Claude Managed Agents (beta), and every secret should go into one. System prompts, agent definitions and messages are the wrong places for keys. A session or deployment uses a vault when its create request includes the vault's ID. The field is `vault_ids`, spelled `vaultIds` in the Java SDK, `vaultIDs` in PHP, `VaultIds` in C# and `VaultIDs` in Go.